**When `CompactBeforeNextTurn()` is skipped**

`CompactBeforeNextTurn()` schedules a summary of the conversation in the Anthropic Go SDK's tool runner (beta `compact-2026-09-04`), but the pending compaction is not always carried out. It is skipped, with a warning printed to stderr, if the run ends on a turn cut short with tool calls that never ran, for example at `max_tokens`. With the resumption beta, the same holds for a turn whose last complete block is thinking or a server tool's call or result. The compaction is also skipped if the run stops at `MaxIterations` or you stop iterating.